**How do I get Claude to quit suggesting connectors? I don't want to lose the ones I've set up.**

Turn off **Connector search**. On claude.ai or in the Claude desktop app, go to **Settings > Capabilities** and switch off that toggle, which is on by default. Claude then stops searching the Connectors Directory for connectors to suggest. In new chats, it also stops asking you to choose between connectors before using one. Your existing connectors stay connected, so nothing you've set up is removed. If you want suggestions again later, turn **Connector search** back on and they return in new chats.